**Add key** on claude.ai is also the way to retry after adding a customer-managed encryption key (CMEK) has failed. Clicking it again opens the dialog box with the details entered earlier. From there, select the checkbox, click **Continue**, and then click **Add**. That last click runs the check on the key once more.